# Worked example: an Argo CD install named `tunnel-east` gets a new Claude Enterprise MCP tunnel token

A team deploys its Claude Enterprise MCP tunnel stack with Argo CD under the install name `tunnel-east`, and it creates the Kubernetes Secret for the connect token (the token that the tunnel client reads at startup) by hand. Two conventions shape the commands. Argo CD and `kubectl apply` installs, Kustomize included, follow the Helm instructions wherever the tool has none of its own. The Helm commands assume `values.yaml` and the name `mcp-tunnel` unless a step says otherwise, so this team substitutes `tunnel-east` throughout.

The new token goes into a fresh Secret, and `kubectl` prints that Secret's name:

```bash
(
  printf 'Connect token: '; read -rs TOKEN; echo
  [ -n "$TOKEN" ] && printf %s "$TOKEN" |
    kubectl -n tunnel-east create secret generic "tunnel-connect-$(date +%Y%m%d%H%M)" \
      --from-file=connect-token=/dev/stdin
)
```

Next, the team notes the current value of `tunnel.connectTokenSecret`, replaces it with the printed name, and applies the change. It waits for two conditions: every old pod is gone, and every new pod is Ready, which means connected to Anthropic. Had the new pods failed to become Ready, the team would have kept the old token, restored the recorded name, and applied that change.

One more command lists the Secret that each pod reads:

```bash
kubectl -n tunnel-east get pods -l app.kubernetes.io/instance=tunnel-east,app.kubernetes.io/component=gateway \
  -o jsonpath='{..env[?(@.name=="TUNNEL_TOKEN")].valueFrom.secretKeyRef.name}'
```

The replacement continues only when the new name is the sole name in that output.